The `input_type` parameter of Voyage AI's embedding models states whether a text is a query or a document. Every retrieval use case, such as RAG (retrieval-augmented generation), should set it: `input_type="query"` for the search text and `input_type="document"` for the material being searched. It should be neither left out nor set to `None`. Declaring the type can produce better dense vector representations, which can raise retrieval quality. With the `voyageai` Python package:

```python
import voyageai

vo = voyageai.Client()
doc_embds = vo.embed(["Sample text 1"], model="voyage-4", input_type="document").embeddings
query_embd = vo.embed(["Sample query"], model="voyage-4", input_type="query").embeddings[0]
```